`high` effort, one of the Claude API levels that set tokens spent per response, covered a wide span in Anthropic's three-run sweep on Claude Opus 5.5: 19–116 thinking tokens and 450–578 output tokens. The runs at `medium` used 77–97 thinking tokens, so one `high` run thought less than every `medium` run. Runs vary, which is the reason to test many prompts and compare the averages for each level.